The `/one-pager` command in the Investment Banking plugin of Anthropic's anthropics/financial-services repository includes a layout template for its one-page company profile. The header carries the company name and ticker along with a logo, and a line citing sources runs at the bottom. The Company Overview quadrant covers HQ, founding, employees, CEO, CFO, market cap and industry. The Business & Positioning quadrant covers the core business description, key products/services, competitive positioning and growth drivers.